**`UserMessageParam | AssistantMessageParam | SystemMessageParam` in TypeScript**

This union is what `MessageParam` became in version 1 of the Anthropic TypeScript SDK, replacing a single interface. Only types changed, and a literal naming its role compiles as before, so most code is untouched:

```typescript
const message: Anthropic.MessageParam = { role: "user", content: "Hello, Claude" };
```

The system member is stricter. Its `content` is a string or text blocks, with `tool_addition` and `tool_removal` blocks added in `beta`, so an image block there is a compile error.